Whether Claude needs to answer decides which kind of Claude Code channel to build. If Claude only has to receive monitoring events, webhooks or alerts and act on them, a one-way channel is enough. If Claude must also send messages back, as a chat bridge requires, the MCP server exposes a reply tool as well, and that makes it a two-way channel. Both kinds belong to the channels research preview, which needs explicit enablement in Team and Enterprise organizations.